`review-pr-ci`, the CI review command in anthropics/claude-cookbooks, hands the code review itself to an agent named code-reviewer. Claude is told to use the Task tool with this setting and to pass the agent the diff and the changed files:

```
subagent_type: "code-reviewer"
```

According to the command, the code-reviewer agent analyzes five areas: code quality and best practices, potential bugs or issues, security concerns, performance considerations, and documentation and comments.